Sam plans routes for a touring band and asks his terminal assistant a long question that needs many lookups, one after another. The assistant works for a while and then halts with this line:

```text
[Stopped after 10 tool-use turns]
```

His assistant is the client from the Rust version of the Model Context Protocol (MCP) "Build an MCP client" tutorial. For each query, that client repeats a cycle: Claude requests tools, the client runs them through the MCP session, and the results go back to Claude. The cycle ends when Claude answers without a tool call or when the constant `MAX_TOOL_TURNS` is reached. The message means Sam's query hit that limit.

For workflows that need more rounds, the fix is to raise `MAX_TOOL_TURNS` in `src/main.rs`. The tutorial still advises capping tool turns per query, so the limit is raised, not removed.